**Q: My understanding is that Freedom Forever's Claude email agent still hands some permit emails to people. Correct? And what does a run cost?**

That's correct. In Anthropic's case study, solar installer Freedom Forever reported that its permit email agent, built on Claude Agent SDK, fully processed about 71% of emails without human intervention. Even in cases that required a handoff, the human work was greatly reduced. Each execution cost $0.20–$0.35 and completed in about two minutes, which the case study puts at two to five times less than the human equivalent. The agent handled approximately 19,000 emails from hundreds of utility companies in its first month of production.